For a tutoring app on Claude Mythos 5.1 whose students work on a problem for 15 minutes before replying, the 1-hour prompt cache lifetime looks like the obvious fix, but its 2x write price is usually the more expensive route. Staying on the default 5-minute TTL (time-to-live) and sending keep-alives, idle-time requests that refresh the entry, tends to be cheaper for 5-60 minute pauses. The same holds on Claude Mythos 5.2, Claude Fable 5.2 and Claude Fable 5.1. The advantage disappears when pauses routinely come close to an hour.